# Mirror the whole gateway snippet, not one key

Putting a single policy key into a client-side managed settings source can make Claude Code select that source. For a Claude apps gateway rollout, the three keys below should therefore travel together, first in the managed settings file and then in every client-side source ranked above it:

```json
{
  "forceLoginMethod": "gateway",
  "forceLoginGatewayUrl": "https://claude-gateway.internal.example.com",
  "parentSettingsBehavior": "merge"
}
```

Placement matters because Claude Code looks nowhere but the selected source for `parentSettingsBehavior`, the opt-in for settings that Claude Desktop passes at launch.